A front-end developer's team has already settled on its own set of components. He wants new mockups made in Claude Design to use those components, and he is looking for a way to bring them in.

The command for this is:

```
/design-sync
```

Anthropic's June 17, 2026 changelog entry for Claude Design says to use `/design-sync` to pull in your design system, meaning the shared components a team designs with. Pulling it in matters because, since that beta update, Claude Design keeps to a user's design system across projects.

He should not confuse it with `/design`, a similarly named command from the same announcement. `/design` is for starting from a Claude Code session, while `/design-sync` is the one that brings a design system into Claude Design.